An instructor runs a TypeScript tutoring agent for a programming bootcamp. A student picks a more explanatory way of answering, and the instructor wants that choice remembered next time. So far he has edited a settings file by hand.

The TypeScript Claude Agent SDK's `updateSettings()` method writes one allowlisted key to a settings file. On `session`, the object that `query()` returns for a streaming-input session, he calls:

```typescript
await session.updateSettings("localSettings", { outputStyle: "Explanatory" });
```

That output style persists for the project's later sessions that load `local` settings. Default options load them, but a session whose `settingSources` lists only `"project"` skips them. The method cannot write arbitrary keys: the `updateSettings()` reference names the key each settings source accepts, when it takes effect, and the version requirements.